Picture a company with three trust domains in Idira Secure Workload Access (SWA), all hosting workloads that trade their JWT-SVIDs (short-lived JWTs carrying a SPIFFE ID) for Anthropic access tokens. The three domains have three different issuer URLs and three separate sets of signing keys. To connect them to the Claude API through Workload Identity Federation, the company registers three federation issuers, one for each trust domain.